**Does `thinking.display: "updates"` work across the whole Claude 5 family? I have Claude Opus 5, Haiku 5.5 and Fable 5 in rotation.**

Of those three, only Claude Fable 5 is listed. The supported models are Claude Opus 5.5, Opus 5.6, Sonnet 5.5 (with adaptive thinking), Sonnet 5.6, Fable 5, Fable 5.1, Fable 5.2, Mythos 5.1 and Mythos 5.2.

A supported model isn't sufficient alone. The request must also carry beta `thinking-display-updates-2026-08-18`; without it, `"updates"` is rejected as an unknown `display` value. The feature is in beta on the Claude API, Claude Platform on AWS, Amazon Bedrock, Vertex AI and Microsoft Foundry, and you pass the beta value in the way each platform expects.